The Art Blocks pattern is the name that Anthropic's algorithmic-art skill, in the anthropics/skills repository, gives to seeded randomness in p5.js. The skill requires it for reproducibility. Claude sets a seed, either a fixed number or a hash from user input, and passes it to both `randomSeed` and `noiseSeed`:

```javascript
// ALWAYS use a seed for reproducibility
let seed = 12345; // or hash from user input
randomSeed(seed);
noiseSeed(seed);
```